**"Standing consent" in Anthropic's orchestration mode example: what does it mean in practice?**

It means permission to fan out without asking each time. The example's custom `Workflow` tool, which runs subtasks as parallel agents through the Claude API, is normally opt-in. Its description says that the opt-in becomes standing for as long as a system message confirms orchestration mode is on. During that time the model is instructed to write and run a workflow for every substantive task by default and to lean toward adversarial verification, in which a second wave of agents checks the first wave's findings. Working alone is reserved for conversational turns and trivial mechanical edits. Once a system message announces that the mode is off, the opt-in rule returns, so the user has to ask explicitly for a workflow.